Twelve engineers at a greenhouse automation startup use Claude Code through the company's claude.ai Team plan. The office manager wants to know whether the seats get used, and a developer has spent the morning looking for a key that would unlock a usage report.

Two routes are open to a Team plan organization. The first is the Analytics dashboard in claude.ai, available on Team and Enterprise plans. The second is OpenTelemetry export, which works on any plan.

The Claude Enterprise Analytics API is closed to them: it reports Claude Code activity for Claude Enterprise organizations and isn't available on other plans. The Claude Code Analytics API is no substitute either. It omits usage from subscription sign-ins, which is attributed to the claude.ai organization, and it belongs to the Admin API, which isn't available to organizations on the claude.ai Team plan.